**Three protections for the MCP Registry CI token**

The MCP Registry token used in GitHub Actions has three recommended protections, listed from weakest to strongest:

1. Store it as a GitHub Environment secret, not a repository or organization secret.
2. Limit that environment to the default branch and/or release tags with a deployment branch rule, and protect the branch with required pull request reviews.
3. Add a required reviewer to the environment, so every publish waits for explicit human approval.

The registry itself is in preview.